Anthropic's `audit-support` skill, part of the finance plugin, lists five qualitative factors that can make an account significant when scoping a SOX 404 assessment:

- The account involves complex accounting, such as revenue recognition, derivatives or pensions.
- It is susceptible to fraud, as with cash, revenue or related-party transactions.
- It has had prior misstatements or audit adjustments.
- It involves significant management judgment or estimates.
- It is a new account, or its process has changed significantly.